If a skill from a plugin isn't working in a Claude Agent SDK session, look at how the prompt refers to it. Plugin skills carry their plugin's name as a namespace, so a `greet` skill in `my-plugin` is called as `/my-plugin:greet`, following the pattern `/plugin-name:skill-name`. A Python example:

```python
import asyncio
from claude_agent_sdk import query, ClaudeAgentOptions


async def main():
    async for message in query(
        prompt="/my-plugin:greet",
        options=ClaudeAgentOptions(plugins=[{"type": "local", "path": "./my-plugin"}]),
    ):
        print(message)


asyncio.run(main())
```